A company's only privacy lawyer has two worries in the same week. A new regulation has arrived from outside, and she also suspects that what teams actually do has moved away from what the written policy says. She asks which tool fits which worry.

The `privacy-legal` plugin in Anthropic's claude-for-legal repository separates the two by direction of change. Incoming regulations go to gap analysis, the `reg-gap-analysis` skill, which compares a new regulation with current policy and practice and produces a remediation plan:

```
/privacy-legal:reg-gap-analysis [regulation]
```

Internal practice drift, the gap that opens between policy and practice, belongs to the policy monitor. The `policy-monitor` skill crawls outputs for that drift and drafts policy language updates:

```
/privacy-legal:policy-monitor
```

Its sweep needs an outputs folder configured during setup. Both tools produce drafts that she reviews as the attorney.